Your Anthropic account representative can tell you whether your organization on Claude Models on Google Cloud (Anthropic managed) qualifies to use Covered Models under zero data retention (ZDR). Covered Models, such as Claude Opus 5.6, otherwise require 30-day data retention. When the organization doesn't qualify, two options remain. Workloads that need ZDR can stay on a model that has no 30-day retention requirement, or you can look at the other ways to use a Covered Model.